**Q: I assumed the Java LSP (Eclipse JDT.LS) plugin for Claude Code only reads code and reports errors. Does it stop there?**

No, it also has refactoring capabilities, that is, support for restructuring existing Java source. The plugin's listing on the Claude marketplace names four of them: import organization, code actions, quick fixes, and source refactoring. These sit alongside the plugin's analysis features, such as syntax error detection. The plugin integrates the Eclipse JDT Language Server (JDT.LS) with Claude Code, and Claude Code draws on that server for refactoring operations while you work on Java projects.